**Q: Security posture endpoint, Compliance API, and this comes back. What went wrong?**

```text
Missing required scopes. Got: ['read:compliance_user_data'] Needed one of: ['read:compliance_org_data', 'read:org_audit']
```

This 403 `permission_error` means that your key lacks `read:compliance_org_data`. The same message appears on the organizations, roles, groups and effective-settings endpoints. It has two common causes, and the key's prefix tells you which one to suspect:

- `sk-ant-api01-...` is a Compliance Access Key, and it was created without that scope.
- `sk-ant-admin01-...` is a Console Admin API key, and one created on the Claude Console Admin keys page can't hold that scope.

In both cases, create a new Compliance Access Key with `read:compliance_org_data` selected. An existing Compliance Access Key can't gain the scope.